# Lab exercise: three `allowed_hosts` values, three outcomes

This exercise uses a Claude Managed Agents cloud environment with `limited` networking, under the rules released on October 7, 2026. `allowed_hosts` belongs to the environment, and `allowed_domains` is a list on a web tool (`web_search` or `web_fetch`). Predict each result before reading it.

**Trial 1: no hosts.** Leave `allowed_hosts` empty, set no `allowed_domains`, and turn on `allow_package_managers` and `allow_mcp_servers`. Neither web tool returns a page or a search result, because those two settings add no hosts for `web_search` or `web_fetch`.

**Trial 2: the parent host.** Set `allowed_hosts` to:

```json
["example.com"]
```

Give the enabled `web_search` tool an `allowed_domains` entry of `docs.example.com`. Creating the session fails with a 400 error. An `allowed_hosts` entry matches one exact host unless it starts with `*.`, so `docs.example.com` is not within `["example.com"]`. A session update that adds the same entry fails in the same way.

**Trial 3: the exact host.** Set `allowed_hosts` to:

```json
["example.com", "docs.example.com"]
```

The `allowed_domains` entry now falls within `allowed_hosts`, which resolves the 400 error. Removing `docs.example.com` from `allowed_domains` would also have resolved it. The two fixes differ in reach, since a host added to `allowed_hosts` is opened to the sandbox as well.

**Follow-up observation.** Remove the `allowed_domains` list, keep the Trial 3 hosts, and have the agent search a broad topic. `web_search` omits results from every host that `allowed_hosts` does not match, so the agent sees a shorter result list than an `unrestricted` environment would give it.